Skill and plugin security scanning is off in a Claude Enterprise organization that has customer-managed encryption keys (CMEK), and the setting can't be turned on. Installation still proceeds, so skills and plugins are added without a scan. Claude Security, which is in beta, is also off under CMEK, regardless of how the organization's settings are configured.